Finding out who created, last updated or archived an Anthropic service account comes down to reading a tagged ID that begins with `user_` or `svac_`. The public beta Anthropic Terraform provider reports one such ID for each event on the `anthropic_service_account` resource. Creation maps to `created_by_actor_id`, the most recent update to `updated_by_actor_id`, and archiving to `archived_by_actor_id`, all of them read-only.